**Can I glue a harness reminder onto the user's text to save a message?**

*Claude Sonnet 5.5. My app wants to add "run the tests before finishing" on the same turn as tool results and a user comment. One block for both?*

No: on Claude Sonnet 5.5 and Claude Haiku 5.5, a notice and the user's words never share a block. The user's words go in a `text` block after the last `tool_result`, and your reminder goes in a separate mid-conversation system message after that `user` message.

Both forms only append, so neither affects the preserved-thinking check, which verifies that the conversation before a replayed `thinking` block is unchanged. Send reminders sparingly, though: Claude Sonnet 5.5 can ignore your instructions and reminders when they follow every tool result, so don't attach one to each.